# How to install Claude Code with apt on Debian or Ubuntu

Claude Code has a signed apt repository. These steps add its signing key, check the key, and install from the `stable` channel, which serves a version that is typically about a week old.

**1. Check for the tools.** The key is downloaded with `curl` and verified with `gpg`, and a fresh Debian or Ubuntu system may not include them. If either one reports `command not found`, install both:

```bash
sudo apt install curl gnupg
```

**2. Download the signing key** into a keyring directory:

```bash
sudo install -d -m 0755 /etc/apt/keyrings
sudo curl -fsSL https://downloads.claude.ai/keys/claude-code.asc \
  -o /etc/apt/keyrings/claude-code.asc
```

**3. Confirm that the key arrived and belongs to Anthropic:**

```bash
gpg --show-keys /etc/apt/keyrings/claude-code.asc
```

Exactly one fingerprint should appear: `31DDDE24DDFAB679F42D7BD2BAA929FF1A7ECACE`. Do this check before going on, because a failed download otherwise shows up later, when `apt update` stops with `NO_PUBKEY BAA929FF1A7ECACE`.

**4. Register the repository and install:**

```bash
echo "deb [signed-by=/etc/apt/keyrings/claude-code.asc] https://downloads.claude.ai/claude-code/apt/stable stable main" \
| sudo tee /etc/apt/sources.list.d/claude-code.list
sudo apt update
sudo apt install claude-code
```

To follow the `latest` channel, which serves each release as soon as it ships, edit two parts of the `deb` line. The URL path and the suite name both change, giving `https://downloads.claude.ai/claude-code/apt/latest latest main`.

**5. Upgrade it yourself.** An apt installation is not auto-updated by Claude Code. New versions come through the ordinary system upgrade workflow:

```bash
sudo apt update && sudo apt upgrade claude-code
```